**Q: We use MCP Enterprise-Managed Authorization. Once I revoke someone in the identity provider, they're cut off from every MCP server instantly, right?**

Not necessarily instantly. Under the Enterprise-Managed Authorization extension for the Model Context Protocol (MCP), revoking an employee's access makes the identity provider (IdP) stop issuing ID-JAGs for that employee to any MCP client. An ID-JAG (Identity Assertion JWT Authorization Grant) is the token a client exchanges for an access token at the MCP Authorization Server, so one revocation stops new grants across all clients.

The exception is tokens already handed out. Access tokens issued before the revocation keep working until they expire or are revoked. When you offboard someone, account for that window instead of assuming the change in the IdP ends existing access at once.